**I'm running my first MCP group meeting. Where do the agenda and the notes go, and is there a deadline?**

Under SEP-2149, the Final governance proposal for Model Context Protocol (MCP) Working Groups and Interest Groups created on 2025-01-15, the agenda must be published and publicly available. You should post it, or a link to it, as a GitHub Discussion in the Meeting Notes category of the modelcontextprotocol repository, at https://github.com/modelcontextprotocol/modelcontextprotocol/discussions/.

The notes carry the deadline. They must be published within 48 hours, and they go into the same discussion that holds the agenda, so anyone following the group finds the plan and the record of a meeting in one thread.